A podcast production studio wants its scheduling agent to post episode updates in Slack. After the OAuth flow, the Java service holds a token, an expiry time and refresh details, and the developer is unsure what object to put them in.

For a Claude Managed Agents (beta) vault, which stores credentials for MCP servers, an OAuth login is described by `BetaManagedAgentsMcpOAuthCreateParams`. Its builder takes four things: `mcpServerUrl`, the address of the MCP server the login is for; `accessToken`; `expiresAt`; and `refresh`, the refresh settings.

```java
var auth = BetaManagedAgentsMcpOAuthCreateParams.builder()
    .mcpServerUrl("https://mcp.slack.com/mcp")
    .accessToken("xoxp-...")
    .expiresAt(OffsetDateTime.parse("2026-04-15T00:00:00Z"))
    .refresh(refreshSettings) // a BetaManagedAgentsMcpOAuthRefreshParams
    .build();
```

The result is passed to `.auth(...)` on `CredentialCreateParams` when the credential is added with `client.beta().vaults().credentials().create(...)`. The URL ties the login to the MCP server that the agent declares without auth.